Migration from classic to granular scopes moves a Zoom app from legacy OAuth scopes to fine-grained ones. The zoom-oauth skill in the partner-built Zoom plugin (anthropics/knowledge-work-plugins) gives five steps:

1. Go to Manage, select the app and edit it.
2. On the Scope page, open the Development tab and click **Migrate**.
3. Review the auto-assigned granular scopes, remove the unnecessary ones and mark the optional ones.
4. Test.
5. Open the Production tab and click **Migrate**.